The private S3 bucket is the subject of an Intermediate Safeguard that Anthropic suggests specifically for Bedrock customers who use Claude. Activating the bucket lets the customer store prompts, the text sent to Claude, and completions, the text Claude returns. The stored material is there for the customer's own evaluation, as part of the AI safety program they build around their deployment.